If a command you exempted from Claude Code's Bash sandbox still hits sandbox limits on file writes or network access, look at how it was written. A command that follows another one after `&&` is among the forms that can remain inside the sandbox even though its text fits your pattern. This exception applies to the patterns in the `sandbox.excludedCommands` setting of `~/.claude/settings.json`.